**The shares endpoint gave me `"data": []`. Safe to record that plugin as unshared?**

Check `next_page` first. In the Claude Enterprise Plugins API, an empty page from `GET /v1/organizations/plugins/{plugin_id}/shares` is the whole list only if its `next_page` is `null`. If `next_page` holds a value, keep paging before you conclude anything.

An empty list with `next_page` of `null` is what you get for a member-owned plugin that its owner has not shared:

```json
{ "data": [], "next_page": null }
```

An organization-owned plugin behaves differently: the request returns `404` rather than an empty list, because shares exist only on member-owned plugins. Handle that as a separate case in your report.